# Design note: observing headless Claude Code runs

Consider a team that runs Claude Code through the SDK or in headless mode and wants to know what each run did. Two releases in April 2026 added three relevant signals and changed one default.

**Trace linking.** Distributed tracing joins work done by separate processes into one trace. Claude Code 2.1.110 (April 15, 2026) made SDK and headless sessions read `TRACEPARENT` and `TRACESTATE` from the environment for that purpose, so the process that launches Claude Code supplies the values as environment variables.

**Plugin health at startup.** A plugin is demoted when its dependencies are unsatisfied. Version 2.1.111 (April 16, 2026) reported this in headless runs that used `--output-format stream-json`: the init event included `plugin_errors` when plugins were demoted for that reason. A consumer of the stream reads the field from the init event.

**Request-level debugging.** Version 2.1.111 also added the `OTEL_LOG_RAW_API_BODIES` environment variable. It emitted full API request bodies and response bodies as OpenTelemetry log events, and its stated purpose was debugging.

**A default tied to telemetry.** Session recap gives context to someone returning to a session. Version 2.1.110 enabled it for users whose telemetry was disabled, which covered Bedrock, Vertex, Foundry and anyone using `DISABLE_TELEMETRY`. The release gave two ways to opt out, `/config` or an environment variable:

```
CLAUDE_CODE_ENABLE_AWAY_SUMMARY=0
```